"We have no script that can judge prose," says the developer behind a bicycle maker's repair help center, where articles written by Claude sometimes omit the tools list. A colleague currently rereads every article.

An Agent Skill on Claude Platform, meaning instructions in a `SKILL.md` file that Claude loads when relevant, can run a validation loop with no code at all. A reference document such as `STYLE_GUIDE.md` acts as the validator, and Claude performs the check by reading and comparing:

```markdown
1. Draft your content following the guidelines in STYLE_GUIDE.md
2. Review against the checklist:
   - Check terminology consistency
   - Verify examples follow the standard format
   - Confirm all required sections are present
3. If issues found:
   - Note each issue with specific section reference
   - Revise the content
   - Review the checklist again
4. Only proceed when all requirements are met
5. Finalize and save the document
```

A missing tools list falls under the required-sections check, so the article is revised and reviewed again before saving.